A professor redesigning a class, a student, a researcher, and a staff team introducing Claude at their institution have different jobs, but one Claude Academy collection is addressed to all of them. Faculty, students, researchers, and the teams bringing Claude to an institution make up the intended audience of Claude for higher education, a set of courses, guides, and workflows for building AI fluency on campus.